**`Instruction file not loaded` lines during a turn**

The `Instruction file not loaded` lines in Claude Code report a memory file withheld by a read restriction, giving the reason and the file's path. They can show up in the conversation during a turn, when Claude works with files in a subdirectory whose own memory file can't be loaded. The lines may not name every withheld file. In that case a final line counts the remainder:

```text
and 3 more instruction files not loaded
```